Screening is the judge's first task in rounds 2 and later under the plan brief of the math-proof plugin's siege skill. The judge checks that each result file from the previous round is a genuine attempt at its query, meaning not a refusal, an empty or near-empty file, off-topic text, or work on a different problem. Files it marks DEGENERATE are ignored in everything that follows. The brief says "This is screening, not grading": a wrong, weak or incomplete answer is still OK.